**Q: With the TypeScript MCP server quickstart for Managed Agents, I'm guessing anyone holding the bearer token can reach every agent in my workspace. Also, how does it deal with streaming?**

That guess is mistaken. The Managed Agents: MCP Server (TypeScript) quickstart in Anthropic's claude-quickstarts repository has an agent allowlist, which limits what a bearer-token holder can reach. Streaming is handled by `wait_for_idle`, one of the nine tools through which the server exposes the Claude Managed Agents Sessions API. That tool turns a session's event stream into a single request/response call, so a client such as Claude Code can send a message and wait for the reply.